An orchestration layer has to be able to collect a finished PowerPoint deck after a headless managed-agent run, one with no open Office app. For that purpose Claude is instructed to put the deck's relative path in its final message. The file itself goes to `./out/<name>.pptx`, and a missing `./out/` directory is to be created. These instructions form the output contract of the `pptx-author` skill in Anthropic's financial-services repository.